**File store log messages and their meanings**

The file store log line reports whether storage for the preview Files API is usable on a self-hosted Claude Managed Agents server. There are three possible outcomes:

- `the file store works: the server wrote, read and deleted an object`: the store is ready.
- `the file store failed its check`: the store isn't ready, and the `error` field on that line states the cause.
- Neither message: go through the logs to confirm that the server started.